**Auditing cache writes on the Claude API: some don't line up with any breakpoint of ours. How do I tell a bug from normal behavior?**

Start with `usage.cache_creation`. It breaks the total in `cache_creation_input_tokens` down by TTL (how long an entry lives) into `ephemeral_5m_input_tokens` and `ephemeral_1h_input_tokens`. Then check whether the request uses a server tool such as web search. When a request already uses caching, server tools automatically insert a 5-minute cache write after the tool results, at a position that you never marked with `cache_control`. Those tokens show up under `ephemeral_5m_input_tokens`. That write is expected behavior and doesn't mean that something invalidated your cached prefix.